The Claude Console, located at `platform.claude.com`, serves as the console for Claude Platform on AWS, and users get to it by way of the AWS Console. Amazon Bedrock does not share it. Both Bedrock offerings for Claude, `bedrock-mantle` and `bedrock-runtime`, are handled in the Bedrock Console instead.